`profile_path` is where the Claude for Manufacturing plugin writes a plant's `## Plant context` block, according to its config-profile contract, `config-profile.md`. The block never goes in the export folder, in a shared or synced folder, or in a file that a repository commits, and the skill says which path it wrote to. An older profile may instead live in `CLAUDE.local.md` or in the project's memory. A reconfigure reads the old profile from there and writes the new files.